Five values cover geo and speed filtering in the Claude API usage report of the legacy Usage and Cost API. Three of them, `global`, `us` and `not_available`, pick a data residency geo, with the last one matching models released before February 2026. The other two, `standard` and `fast`, pick between standard and fast mode usage. When a Claude Console organization calls `/v1/organizations/usage_report/messages`, the three geo values go in `inference_geos[]` and the two speed values go in `speeds[]`.